`GET /v1/compliance/organizations/{organization_id}/security_posture`, the Compliance API's Security posture endpoint, stores no result when it is called. It evaluates the organization's security controls, returns the outcome in the response, and keeps no saved result from that call. The next request evaluates every control again. A developer who wants to compare `id` values against earlier responses has to keep those responses.